While upgrading a bookmark-summarizing app to a newer version of Claude's page-reading tool, a developer is filling in a comparison table of what changes between versions, and one row concerns data retention.

On Claude Platform, the web fetch tool is eligible for Zero Data Retention (ZDR), with restrictions that apply to Covered Models. The version matters, however. `web_fetch_20260209` and later versions are not eligible for Legacy ZDR or EFS ZDR by default. The reason is that they use dynamic filtering, in which Claude writes and runs code to trim fetched content before it reaches the context window.

The workaround is to turn dynamic filtering off by setting `"allowed_callers": ["direct"]` on the tool:

```json
{
  "type": "web_fetch_20260318",
  "name": "web_fetch",
  "allowed_callers": ["direct"]
}
```

With this setting, the app gives up the token savings that filtering brings on long pages.